# Three parties in a browser agent: your code, the SDK, and the API

An agent built on the browser toolset, a beta class in Anthropic's Python and TypeScript SDKs, splits its work among three parties. Knowing where each party stops explains most of the toolset's limits.

**Your code supplies the environment.** The browser toolset and its sibling, the computer toolset, arrive with no browser, no desktop, no ready-made driver, and no URL policy. A driver is the code that operates the browser or desktop. You can take one from a partner integration or implement your own, and the URL policy is yours to write. The browser class also gets its state report from your side. In Python the report comes from the `_browser_state` method, and in TypeScript from the `browserState` option.

**The SDK runs the checks you configure.** It passes each call that clears those checks to your driver and builds the `tool_result` from what the driver returns. An approval rests on the last state report. The page can change after that report, and the SDK does not look at the page a second time before the call runs. An approved call can therefore execute against a page that differs from the one the approval was based on.

**The API enforces the tab rules.** A state report that breaks them is rejected by the Claude API. The SDK offers only partial protection beforehand:

- It does not check that tab IDs are unique.
- It does not check how many tabs there are.
- It does not always check that one tab is active.

A driver that reports two tabs with the same ID, for example, gets no objection from the SDK. The mistake surfaces when the API refuses the report.